Every hour, an agent at a regional weather-alerts startup writes a fresh river-level summary, and a separate job publishes it at two minutes past. Some hours the published summary is the previous one, and the developer suspects a clock bug.

The cause is jitter. A scheduled deployment in Claude Managed Agents (beta header `managed-agents-2026-04-01`) starts an agent session on a cron schedule. Its `schedule.upcoming_runs_at` field lists the exact configured times, but actual execution is shifted to distribute load. The shift can reach 15% of the interval between runs, with a floor of 5 seconds and a cap of 9 minutes. For an hourly schedule, that means a start up to 9 minutes late.

A downstream deadline should therefore not assume the listed timestamp. The publisher can instead follow the run's session through the event stream or webhooks, and publish once the summary exists.